`option.WithHeader` sets an HTTP header in the Anthropic Go SDK. Passed to `anthropic.NewClient`, it adds the header to every request that the client makes. Passed to an individual call with the same header name, it overrides the client's value for that request.

```go
client := anthropic.NewClient(
	option.WithHeader("X-Some-Header", "custom_header_info"),
)

// params is an anthropic.MessageNewParams value
client.Messages.New(context.TODO(), params,
	option.WithHeader("X-Some-Header", "some_other_custom_header_info"),
)
```

This call sends `some_other_custom_header_info`.